At most 14 requests: that is the ceiling for a failing model call when the retry settings are left at their defaults. The number follows from a change to how failed API requests are retried, under which a single limit applies to the model call as a whole. Anthropic made this change in version 2.1.286 of Claude Code, its terminal-based coding tool.